# Code review: rollout script for Claude Code on Agent Platform

A platform engineer submitted the opening of a script that deploys Claude Code to a team through Google Cloud's Agent Platform (formerly Vertex AI):

```bash
gcloud services enable aiplatform.googleapis.com
export CLOUD_ML_REGION=us
```

**Approach: approved.** Manual setup through environment variables is the route meant for CI and scripted enterprise rollouts. The login wizard is for a person signing in with their own Google Cloud credentials.

**Line 1: change requested.** Manual setup begins by enabling the Agent Platform API, and that step sets the project first. Replace `YOUR-PROJECT-ID` with the real GCP project ID:

```bash
gcloud config set project YOUR-PROJECT-ID
gcloud services enable aiplatform.googleapis.com
```

**Line 2: valid, but confirm the intent.** `CLOUD_ML_REGION` accepts `global`, a multi-region location such as `eu` or `us`, or a specific region such as `us-east5`. The value `us` picks the multi-region location. Claude Code chooses the hostname from that value itself, and its selection includes `aiplatform.us.rep.googleapis.com` and `aiplatform.eu.rep.googleapis.com` for multi-region locations.

**Prerequisites: please list them in the description.** These lines enable the API, which covers one prerequisite. The others are a GCP account with billing enabled, access to the desired Claude models (Claude Sonnet 4.6, for example), an installed and configured Google Cloud SDK (`gcloud`), and quota allocated in the desired GCP region.

**Blocking: no model pins yet.** For a team deployment on Agent Platform, model versions should be pinned before rolling out. Add that along with the remaining manual setup steps.